After a switch of models, a Claude API summarization service that never used thinking might see its output-token charges go up. The explanation to check is whether the new model reasons on every request, adding thinking spend that the old setup did not have. On such a model the main way to bring that spend down is the effort parameter, `output_config.effort`. Both the higher bill and the reliance on effort apply to Claude models whose thinking is always on.